# Why resending a rejected message doesn't help

Suppose a client wraps every send in a loop: on failure, wait and submit the same request again. For a Claude Managed Agents session with async tools (beta, header `managed-agents-2026-04-01`), the known reasons for rejecting a `user.message` event each come with a fix that changes something first. Waiting isn't among those fixes.

Take the budget. Once a session has reached its budget, the API answers a message with 400. The remedy is to raise the budget or remove it, and only then send.

The inference geography is similar. If the workspace doesn't allow the geography that the session uses, a message gets a 400 until the geography is allowed again. An answer to a call might hit the same error, so code that returns call results should expect it too. The agent can still be interrupted during this period.

For the other two known causes, the change is on the sending side. A message bundled with `user.interrupt` or `user.define_outcome` while the session is at `requires_action` gets a 400, and the request has to be split or reordered. A message sent with a credential issued to the agent's environment, or limited to one session, gets a 403 or a 400, and the application has to send it instead.

| Cause | What must change |
| --- | --- |
| Budget reached | The budget |
| Geography not allowed | What the workspace allows |
| Conflicting events | The contents and order of requests |
| Environment or single-session credential | The sender |

These four are not the only possible rejections.